Step one on the Okta side of Claude API Workload Identity Federation is creating a service application and writing down the Client ID that Okta generates for it. This happens in the Okta Admin Console, where the exact clicks differ by org configuration and console version. What stays constant is the kind of integration: an OIDC app meant for machine-to-machine use, which Okta labels **API Services**.